For quick, permissive integrations in local environments, Anthropic's April 22, 2026 article on MCP points to having the agent run an existing command-line tool in a shell, known as the CLI approach. The method is light and fast and also suits sandboxed containers, but the layer it puts between agent and service is thin. Mobile, web and cloud-hosted platforms without an exposed container are where it runs into hard limits. Authentication is left to whatever the CLI itself uses, typically credentials stored in a file on disk.